An intern at a ferry-booking company has a Terraform block ready for the harbor-operations channel in Slack and assumes that Claude has never been configured there. The reviewer asks for proof before approving.

The check comes first for good reason. With Claude Tag (Claude in Slack, a beta API for Claude Enterprise organizations only), the step before writing an `anthropic_beta_claude_tag_slack_channel` resource for Anthropic's Terraform provider is to look the channel up with the Claude Tag API.

If the lookup doesn't return the channel, the intern can add the resource. If it does, the channel is already set up. The intern then either imports the channel or writes each setting worth keeping into `settings`. Applying without doing so clears the stored settings that the block omits, with no way to restore them, and that can turn Claude on or off in the channel.